A liveness alert for self-hosted Claude Managed Agents workers (beta) needs to know how many of them have recently polled the environment's queue. The queue statistics provide this over a 30-second window: a worker is counted if it polled during that period. Python monitoring code fetches the statistics with `client.beta.environments.work.stats()` and finds the count in the field called `workers_polling`.